**Worked example: one learner's rows in Claude Academy Org reports**

Org reports shows an organization its current members' courses, one CSV row per learner per course. This example follows Priya through six events.

1. Her company had set her up on anthropic.skilljar.com, Anthropic's old course site, which closes in early December. She imports her own history into Claude Academy before then, signed in with her company's organization, and asks the training manager about anything else arranged there. Her colleague Tom learns on anthropic-partners.skilljar.com, the training site for companies in Anthropic's partner program, which the shutdown doesn't affect.
2. Priya once enrolled in a course on her personal Claude account, which uses the same email address as her company sign-in. The company's report has no row for it until she moves it to the organization. The moved course keeps its original dates.
3. She finishes a course she first added while signed in with a previous employer's organization. It doesn't appear in her current company's report, although she completed it after joining.
4. One of her badges is deleted. That row now shows `state` as Completed with an empty `badge_issued_at`, and stays so until she claims a new badge.
5. She leaves the company, and all her rows disappear from its report, including past completions and badges. When she rejoins with the same Claude account, they reappear.
6. Later she deletes her Academy data. Her rows are now deleted permanently, which would also be the result of deleting her Claude account.